**Q: Am I right that the risk assessment skill in Anthropic's Bio-Research plugin allows for concluding that a project just isn't worth doing, rather than always finding a fix?**

You are right. Alongside de-risking the current plan and reframing the project, the skill's Revised Project Plan phase includes Option C, picking a different project. It holds that sometimes the honest answer is "This has too many miracles", and that this is valuable to know before investing years in the work.

The word "miracles" connects to one of the skill's red flags, The Multiple Miracles, which is a project with more than 2-3 assumptions at risk level 4-5, the unlikely and very unlikely end of its 1-5 scale. The skill says that a project requiring multiple miracles should be avoided or refined.